**Substitution table: what to do when a feature isn't supported**

Most architecture questions about gaps in Claude Models on Google Cloud (Anthropic managed), the Anthropic-run Claude API reached through a Google Cloud project, come down to whether a replacement exists. The table pairs each of these unsupported features with its alternative.

| Your design assumes | Use this instead |
|---|---|
| An API key | Google Cloud credentials |
| An Admin API key | Google Cloud credentials |
| Signing in with Claude (beta) | An app created in an organization on the first-party Claude API |
| Memory stores inside a self-hosted sandbox | A session that runs in a cloud environment |
| MCP tunnels | Not available on this offering |
| Linked billing (beta) | Not available on this offering |
| Workload authorization grants (beta) | Not available on this offering |

A few rows are easy to read too broadly.

The Admin API key row rules out the key and leaves the Admin API in place. Workspaces can still be managed through the Admin API, authenticated with Google Cloud credentials, or in the Claude Console.

The memory row concerns a combination. Claude Managed Agents supports memory stores (beta) and self-hosted sandboxes (beta) on this offering, but it doesn't support the first inside the second.

The MCP row covers tunnels. The MCP connector (beta) is a separate feature, and it's available.

For a feature that you can't find among either the supported or the unsupported ones, ask your Anthropic account representative whether it's available.